**Q: Two ways to change Claude's effort partway through a chat, apparently. How do I choose?**

Ask whether you depend on the prompt cache, which holds prefixes from earlier turns.

- **Per-message effort** sets the new level with a `system` message in `messages`. It keeps the cache, and it requires a model that supports it.
- **A new top-level value** means sending a different `output_config.effort` on the next Messages API request. This can invalidate all or part of the cache.

With caching in use and a supporting model, take the per-message route. Claude Sonnet 5.5 offers it on supported platforms, though not with `thinking: {"type": "between_tools"}`, where a different per-message level returns a 400 error. Without caching, the top-level change has no cache to invalidate.